Speeding up a Claude API application can change what the model says, so a shorter wait alone is not enough to keep a change. Its answers are scored on the project's eval, and unless the developer has said otherwise, they need to match today's score or beat it, with differences inside the noise treated as no drop. Developers willing to trade some quality for speed can name a minimum score; without one, the eval's own passing mark is the minimum. This threshold is called the quality bar.